An organization with workspaces in two regions on Claude Platform on AWS won't see all its activity in one analytics response. A call to the Usage and Cost Analytics API (beta) covers just the workspaces in its endpoint's region, so the other region's workspaces have to be read through that region's endpoint. Falling back to the Admin API's legacy usage or cost report isn't possible, because neither exists on AWS. Permission for the calls comes from two IAM actions, `ListAccountUsage` and `ListAccountCost`.